Currency, in the claude-md-improver skill's rubric, means how well a CLAUDE.md file reflects the current codebase. The criterion is worth 15 points, awarded in full when commands work as documented, file references are accurate and the tech stack is current. Mostly current content with minor staleness is scored 10, several outdated references bring the score to 5, and a severely outdated file gets 0. The skill comes with the CLAUDE.md Management plugin.